**Q: I've managed QA for years, and an agent editing tests makes me nervous. If an agent patches a test, does TestChimp MCP bring a person back into the loop, and how does it decide we're ready to ship?**

Yes, a person is brought in. The Claude marketplace listing for TestChimp MCP says that it flags agent-patched tests for human review, so a test that an agent has patched is marked for someone to look at. On shipping, the listing says TestChimp MCP checks release readiness against two things: verified tests and open issues. Both behaviours are part of the QA workflow that TestChimp gives Claude for a repo, which also includes writing or fixing Playwright tests where coverage is missing.